One tool appears in the Claude marketplace listing for Coteach, the plugin that turns a plain-language description into up to four separate K-12 math diagrams. Anyone checking which tools the plugin names will find a list with a single item under the Tools heading. That item is `CreateDiagrams`, and no other tool is shown alongside it.